**Q: My charts always end up with ugly raw values like 0.452 or 1200000 on them. Does the create-viz skill say anything about how numbers should look?**

A: Yes. The code template in the create-viz skill of Anthropic's Data Analyst plugin includes a comment telling Claude to format numbers appropriately, with three cases spelled out. Percentages should appear as '45.2%' rather than '0.452'. Currency should appear as '$1.2M' rather than '1200000'. Large numbers should be shortened to forms such as '2.3K' or '1.5M' rather than '2300' or '1500000'. Both of the raw values you mention match examples the skill lists as forms to avoid.